# Note to a new teammate: your first run of `prefix_diff.py`

Welcome aboard. Our agent runs on Claude Fable 5.1 through the Claude API, and that model has preserved thinking: each `thinking` block is valid only while the `system` prompt, the `tools` and the messages before it come back as they were. Your first job is to learn whether our code rewrites any of them.

Start from a capture, which is a `.jsonl` file holding one conversation, one request body per line, in send order. Then run:

```text
python3 shared/preserved-thinking-migration/prefix_diff.py captures/conversation-0001.jsonl
```

The script walks the file and compares each request with the one after it. A pair is reported as `MATCH`, or as `MISMATCH` together with a verdict and an attribution line.

Look at `replayed thinking blocks in the later request: N` before you read anything else. With N at 0 there was no block to check, so the pair tells you nothing about preserved thinking either way. Expect that on the first pair of a conversation, and on any harness that strips thinking.

The verdict has four fields in the API's vocabulary:

```text
kind=system_changed; pattern=system_rerendered; sections=system; changed_validated=system.0
```

Hold `pattern` loosely. The script is guessing, and if the API's own header says something different, the API is right.

The attribution line is where you find the code to fix. It gives the site, the first character that changed and the old and new content:

```text
tools: lookup_order description changed at char 23: "...order by id." -> "...order by id. Today is 2026-09-02."
messages[1..2] removed (assistant, user)
```

The second line shows how removals appear, by message index. Because these lines quote conversation content, the output is not safe to share.